Now and then, the first lines of an agent's reply are missing from a command-line tool that a podcast network built for tidying show notes. The code sends the request, awaits it, and only then starts listening.

The order is the problem. A Claude Managed Agents event stream delivers only events that occur after it opens, so anything emitted between sending and listening never arrives on it. The fix is the stream-first pattern: open the stream, then send the message. In TypeScript:

```typescript
const stream = await client.beta.sessions.events.stream(session.id);
await client.beta.sessions.events.send(session.id, {
  events: [{ type: "user.message", content: [{ type: "text", text: "Tidy the show notes" }] }],
});

for await (const event of stream) {
  console.log(event.type);
}
```

A stream can also fail, or end with no error before the turn is over, so real code reconnects until it reads the status that ends the turn.